**Claude connected to PubMed**

A PubMed connection lets Claude access actual papers, extract specific experimental details, and find citations that a researcher might miss. Claude provides reference links to all the articles it mentions and identifies specific sections that the researcher can review in more depth. In genomic data analysis, this turns literature review from a multi-day task into a conversation. These abilities apply when Claude is connected to PubMed.